**Then and now: the traditional startup and the 2026 startup**

Anthropic's "The founder's playbook: Building an AI-native startup" repeatedly sets the traditional startup against the early-stage startup of 2026. The contrasts below are the playbook's claims.

*Who counts as a builder.* Founders were once sorted by ability, with technical founders writing code while non-technical ones closed deals and ran business operations. With the models, systems and AI agents of 2026, the wall between "people who can build" and "people with ideas worth building" has dissolved.

*Headcount.* The traditional model assumed a company had to hire engineers to build, salespeople to sell and ops people to run the business, and it read headcount as a sign of organizational momentum and product maturity. Early-stage startups in 2026 are extremely lean by design, often the founder alone or with a few others. By centering technical and organizational development on AI as infrastructure, they can reach product validation, early revenue or even profitability before scaling the team.

*Knowledge.* First-year questions, such as how to structure a cap table (the record of who owns the company's equity) or what belongs in an enterprise software contract, all had the same answer: find someone who knows. A bootstrapped or pre-seed founder could lose building time to that search, or possibly burn a chunk of early capital on a consultant. AI now acts as an "on-call expert for every domain."

*Software.* Building a product used to require a technical co-founder, a contract dev shop or a runway long enough to hire an engineering team. With agentic coding, in which a founder directs AI in plain language to produce the codebase, the path from "I have an idea" to "I have a product" is measured in days, not months. The founder concentrates on what to build and why, and AI handles the construction.